Late on Friday, a site reliability engineer edited a setting by hand to stop an outage. Within hours the setting was back to its old value and the errors had returned. Nobody admits to touching it.

The deploy-rollout triage reference in Anthropic's On-Call Kit, an example playbook that teams replace with their own content, treats this as a recurring cause worth its own check. When a hand-applied config fix vanishes within hours and deployment automation manages that config from a template, the automation usually re-applied the template over the manual change. To confirm, he looks in the deploys feed for template apply events around the time the fix vanished.

The durable fix must land in the template. The manual path only buys time until the next apply, and the reference says to note that when using it.